# Working with one specific skill version in Python

Acting on a single version of a skill takes two identifiers in the Anthropic Python SDK: the version, which comes first, and the skill's ID, which has to be written as the keyword `skill_id=`. A version's content arrives as a `BinaryAPIResponse` from GET /v1/skills/{skill_id}/versions/{version}/content. Its record arrives as a `BetaSkillVersion` from GET /v1/skills/{skill_id}/versions/{version}, and a DELETE on that path yields a `BetaDeletedSkillVersion`. The matching beta methods, each declared as `(version, *, skill_id)`, are `download`, `retrieve` and `delete` on `client.beta.skills.versions`.

```python
versions = client.beta.skills.versions   # client is the SDK client
versions.download(version, skill_id=skill_id)   # BinaryAPIResponse
versions.retrieve(version, skill_id=skill_id)   # BetaSkillVersion
versions.delete(version, skill_id=skill_id)     # BetaDeletedSkillVersion
```